While auditing an older contract-review service, Viktor plans two experiments. He wants tool input to stream in finer pieces, and he wants to test a much larger context for very long agreements. The service's Anthropic library is stuck at 0.53.0.

Both experiments depend on identifiers that the Anthropic TypeScript SDK (anthropic-sdk-typescript) gained after that version. Support for `fine-grained-tool-streaming-2025-05-14` was added in version 0.54.0, released on 2025-06-11. The `context-1m-2025-08-07` beta was added in version 0.60.0, released on 2025-08-13.

The date inside each identifier differs from the date of the SDK release that supported it, so Viktor goes by the version numbers. The streaming experiment needs 0.54.0 or later, and running both needs 0.60.0 or later. He treats the larger context as a beta, since `context-1m-2025-08-07` was added as one.